**Strip Profiles in the Investment Banking Plugin**

A strip profile is a company profile used in pitch books, deal materials and client presentations. The fsi-strip-profile skill, part of the investment-banking plugin in Anthropic's GitHub repository anthropics/financial-services, produces these profiles as 1-4 information-dense slides built from quadrant layouts, charts and tables.

The skill ranks maximum information density as its #1 goal. Its test is whether a busy executive can understand the entire company story in 30 seconds, and it asks for every quadrant to be filled to capacity. The content targets make that concrete. Company Overview carries 6-8 bullets at minimum. Business & Positioning also carries 6-8 bullets. Key Financials holds either a table of 8-10 rows or a chart accompanied by 4-5 key metrics. The fourth quadrant has 5-7 bullets covering ownership %, recent M&A, developments and catalysts.

Work proceeds in three steps: clarify requirements, research and plan, and then create the slides one by one. The first step consists of two questions for the user. Claude is told to ask whether the profile should be single-slide or multi-slide (3-4 slides), and whether any focus areas or topics deserve emphasis. Research begins only after the user confirms.

The third step is also paced by the user. Claude is instructed to build only one slide at a time with PptxGenJS, to show the slide image along with a download link, and then to stop. The next slide may not be started until the user gives explicit approval.